**Newbie question: I keep seeing dated strings like `resumption-2026-10-08` in Claude API requests. What are they for?**

That string is a beta header value. On Claude Platform, beta headers give you access to experimental features and new model capabilities before they become part of the standard API. You send the value in the `anthropic-beta` header.

```
anthropic-beta: resumption-2026-10-08
```

This particular value belongs to Resumable Messages, which let a long response pause and finish in a later request with a resumption token, so Claude continues its work instead of starting again. Resumable Messages are in beta on select models, and the header is required to use them.